**Which Kubernetes objects hold the certificate and key material for the self-hosted Claude Managed Agents egress gateway?**

The gateway, a proxy between sandboxes and the internet, needs a certificate authority (CA) and a random gateway key. Create the CA with OpenSSL as a P-384 EC certificate valid for 825 days, then store both items:

```bash
kubectl -n cma create secret tls cma-egress-ca --cert=egress-ca.crt --key=egress-ca.key
kubectl -n cma-server create configmap cma-egress-ca --from-file=ca.crt=egress-ca.crt
GATEWAY_KEY=$(openssl rand -hex 32)
printf %s "$GATEWAY_KEY" | kubectl -n cma create secret generic cma-egress-gateway-key --from-file=gateway-key=/dev/stdin
printf %s "$GATEWAY_KEY" | kubectl -n cma-server create secret generic cma-egress-gateway-key --from-file=gateway-key=/dev/stdin
unset GATEWAY_KEY
```

The same gateway key goes into both namespaces. Afterward, delete the file `egress-ca.key`, the CA's private key. Whoever holds it can impersonate any website to your sandboxes.